**How does an obsolete agent get retired on Claude Platform on AWS, and what permission controls that?**

You archive it. Agents support archive only, with no hard delete, and the call `POST /v1/agents/{id}/archive` is authorized by the IAM action `ArchiveAgent`.

That name matters when writing denies. A policy denying `aws-external-anthropic:Delete*` does not block `ArchiveAgent`, so such a policy leaves archiving open. To shut off every write route under `/v1/agents`, deny these three actions together: `CreateAgent` (`POST /v1/agents`), `UpdateAgent` (`POST /v1/agents/{id}`) and `ArchiveAgent`.